Rafael, a university student in Porto Alegre, remembers paying for a course months ago but cannot find the charge. He also wants to look over his bills. Belvo MCP, a connector in the Claude marketplace that lets Claude use a person's own financial information, is available for bank accounts in Brazil. Among its tools, the named functions that it offers, six are open finance tools:

- `open_finance_list_accounts`
- `open_finance_list_bills`
- `open_finance_list_investments`
- `open_finance_list_owners`
- `open_finance_list_transactions`
- `open_finance_search_transactions`

Five of the names contain `list`, for accounts, bills, investments, owners and transactions. The sixth contains `search` and is the second tool named for transactions. By name, `open_finance_search_transactions` matches Rafael's missing charge and `open_finance_list_bills` matches his bills. He adds Belvo as a connector, links his bank account, and asks Claude about both.